# Design note: plugin handling in a Python agent compared with TypeScript

**Context.** An agent built on the Claude Agent SDK gets extra capabilities from plugins, which are local directories that extend Claude Code. A plugin can bring skills that Claude invokes autonomously when relevant, agents that act as specialized subagents for specific tasks, hooks that handle tool use and other events, and MCP servers that integrate external tools via the Model Context Protocol. This note records how the choice of SDK language affects plugin handling.

**Loading at the start of a session.** Both SDKs accept a `plugins` option. The Python version passes it through `ClaudeAgentOptions`:

```python
import asyncio
from claude_agent_sdk import query, ClaudeAgentOptions


async def main():
    async for message in query(
        prompt="Hello",
        options=ClaudeAgentOptions(
            plugins=[
                {"type": "local", "path": "./my-plugin"},
                {"type": "local", "path": "/absolute/path/to/another-plugin"},
            ]
        ),
    ):
        pass


asyncio.run(main())
```

**Applying edits during a session.** Here the languages differ. TypeScript has a `reloadPlugins()` method on its `Query` object, which applies changes to a plugin's skills, commands, agents, or hooks with no new session. Python has no equivalent method, so a Python agent sends `/reload-plugins` as a prompt in the session.

**Adding a plugin during a session.** The `addPlugins` option belongs to the TypeScript `reloadPlugins()` call, made on the `Query` object that `query()` returned. It needs TypeScript Agent SDK v0.3.301 or later, and every entry is a `{ type: "local", path }` object whose `path` is absolute.

**Decision.** The Python agent lists its plugins in `ClaudeAgentOptions` at startup and uses `/reload-plugins` after editing them.